# Zoom Chatbot API Webhook Events in the Zoom Plugin's Team Chat Skill

Anthropic's knowledge-work-plugins repository on GitHub contains a partner-built Zoom plugin, a Claude plugin for planning, building and debugging Zoom integrations. Its Team Chat skill includes a webhook events reference for the Zoom Chatbot API, kept in the file `partner-built/zoom-plugin/skills/team-chat/references/webhook-events.md`. That reference names five common event types that a developer will handle: `bot_notification`, `interactive_message_actions`, `chat_message.submit`, `bot_installed` and `app_deauthorized`. It presents them as common types, so the list should not be read as a complete catalogue.

Three of the five events report something that a user did. According to the reference, `bot_notification` fires when a user messages the bot or triggers a command, which means that one event type covers both of those actions. A button click produces `interactive_message_actions`. A form submission produces a different event, `chat_message.submit`, so clicks and submissions reach the handler under separate names.

The remaining two events concern whether the bot is present at all. The reference says that `bot_installed` is sent when the bot is added to an account. Its counterpart, `app_deauthorized`, covers removal, and the reference gives it two meanings: the bot is removed, or the app is deauthorized.

| Event type | What happened |
|---|---|
| `bot_notification` | A user messaged the bot or triggered a command |
| `interactive_message_actions` | A user clicked a button |
| `chat_message.submit` | A user submitted a form |
| `bot_installed` | The bot was added to an account |
| `app_deauthorized` | The bot was removed or the app was deauthorized |